**Q: What can I actually do with concepts once the SNOMED CT Terminology connector is added to Claude?**

Four concept-level jobs are covered by the SNOMED CT Terminology connector, which links Claude to the SNOMED CT clinical terminology. You can look up a concept, starting from either its code or its name. You can validate a code, confirming that it exists and that it is active. You can test subsumption between concepts, meaning whether one concept falls under another. Finally, you can navigate the hierarchy by retrieving a concept's ancestors, children or descendants.